**What does `MAX_THINKING_TOKENS` limit in Claude Code?**

To put a ceiling on how many tokens a model spends reasoning before it answers, Claude Code offers `MAX_THINKING_TOKENS`. The cap applies to models with a fixed thinking budget. The reasoning it limits, worked through step by step ahead of the response, is called extended thinking. Extended thinking can also be tuned through the effort level, a setting available on Haiku 5.5, Sonnet 4.6 and later, Opus 4.6 and later, and Fable models.